Supermetrics shipped its MCP server, the server whose tools an AI assistant calls to get Supermetrics marketing data, across the major AI assistants. The company invested most heavily in Claude, where the experience matched how marketers work. Anthropic's case study gives two reasons. Claude Cowork renders charts inline in conversation, so a marketer can read a report instead of parsing raw numbers. Claude's connector marketplace was also far enough along for the Supermetrics team to build on with confidence.